Deployment finished, yet the developer of a gym class-scheduling bot can't find the URL or secret needed for the first call. In Claude in Microsoft Foundry, the location depends on the portal layout, set by the **New Foundry** toggle.

With the toggle on, select **Build** in the upper-right navigation, then **Models** in the left pane, and open the Claude deployment. Its **Details** tab shows the **Target URI**, which is the endpoint URL, and the **Key**, which is the API key.

With the toggle off, the classic layout appears and the menus differ. Deployments and their endpoint details are in **Models + endpoints**, under **My assets**. Finding and deploying a model happens in **Model catalog** in the left pane. A developer whose screen doesn't match a teammate's directions should check that toggle first.